The search-strategies reference in Anthropic's cowork-plugin-customizer skill, found in the knowledge-work-plugins repository, handles design tools with one query over three product names:

```
"Figma" OR "Sketch" OR "Adobe XD"
```

It pairs the search with two kinds of evidence to look for, design file links and handoff discussions. The aim is to identify the design tool an organization uses while a plugin is being customized.